**If a member publishes a skill to the whole org, does it go live right away or wait for an admin? How can I check from a script?**

That depends on the organization's publishing policy, which the Compliance API exposes through `GET /v1/compliance/organizations/{organization_id}/settings`. Find `claude_ai_skill_publish_policy`, the admin setting called "Publishing". It covers plugins as well as skills:

```json
{"type": "skill_publish_policy", "name": "claude_ai_skill_publish_policy", "value": "review"}
```

With `open`, the item is published without review. With `review`, it's held until an administrator approves it. With `off`, publishing is refused. A member's role can restrict this further, and role limits aren't reflected in the response. If your script reads the boolean `org_wide_skill_sharing_enabled`, use `claude_ai_skill_publish_policy` instead whenever the response includes it.